An audiobook production agent in TypeScript checks narration against the manuscript, one chapter after another. The end of a chapter is the natural point to condense the conversation, and the developer wants to trigger that herself. Her requests carry the beta `compact-2026-01-12`.

The Claude SDK tool runner (beta), which automates the tool-calling loop, has a method for compacting when the developer chooses: `compactBeforeNextTurn()`, in `@anthropic-ai/sdk` 0.127.0 and later. The Python equivalent is `compact_before_next_turn()`, in `anthropic` 1.7.0 and later.

Both methods need the beta `compact-2026-09-04`. The one she has, `compact-2026-01-12`, belongs to server-side compaction with a `compact_20260112` edit. She confirms her SDK version, switches the beta and calls the method after each chapter. She also checks her model and platform against the Availability section of `https://platform.claude.com/docs/en/build-with-claude/compaction-on-demand`.